**Can someone show me a small, working managed-settings.json for Claude Code? I want to keep it away from our .env and secrets folder.**

This organization policy file does that and a bit more:

```json
{
  "permissions": {
    "deny": [
      "Read(./.env)",
      "Read(./secrets/**)"
    ],
    "disableBypassPermissionsMode": "disable"
  },
  "allowManagedPermissionRulesOnly": true
}
```

It adds two `Read` deny rules, turns off `bypassPermissions` mode, and limits which permission rules from user, project, and local files and from `--allowedTools` apply.

Know its limit before relying on it: with `Read` rules alone, programs such as scripts and MCP servers can still open the denied files. A managed MCP allowlist is how you limit which MCP servers developers can run.